Lucia is building a routing table for her media company's LLM gateway, keyed on the model name in each Claude Code request. Her rule for `claude-opus-4-8` matches some developers' traffic and misses the rest.

The model ID that Claude Code sends by default depends on the API format the client speaks:

| Connection | Default model ID |
| :- | :- |
| Amazon Bedrock or Google Cloud's Agent Platform format | The provider's form, such as `us.anthropic.claude-opus-4-8` on Amazon Bedrock |
| Anthropic Messages format | Anthropic IDs, such as `claude-opus-4-8` |

Developers who set `ANTHROPIC_BASE_URL` use Anthropic Messages and match her rule. Those who set `CLAUDE_CODE_USE_BEDROCK=1` with `ANTHROPIC_BEDROCK_BASE_URL` send Bedrock's form instead. If Lucia's gateway exposes both formats, her routing table needs to recognize both kinds of ID.